A person holding memories exported from another AI service needs somewhere in Claude to paste them. On the new memory experience, that text box appears next to the recommended prompt for requesting the export from the old service. Reaching it takes a visit to Settings > Your Claude, or to Settings > Memory for anyone with the older Settings layout, followed by selecting "Import", which starts the experimental memory import flow on the web or Claude Desktop.